In Claude for Government, the Claude Desktop notice "Claude may stop connecting to some older servers" goes away by itself within 24 hours of appearing. The notice is an advance warning of a security change for HTTPS and SSH servers that support only older encryption methods. The Claude for Government admin portal has no setting that hides it. A user can dismiss it with the **X** at the top of the app, though it can return, for example after an app update.